**Retrying a Claude Code plugin connection without waiting 15 minutes**

Editing the plugin config makes Claude Code retry a skipped plugin connection right away. Left alone, the retry happens automatically in 15 minutes. The connection is skipped in the meantime because Claude Code has a recent failure cached. Claude Code announces this state with the plugin message `Skipping connection (recent failure cached; retries automatically in 15 min, or edit the plugin config to retry now)`.